**Confirming which provider a session is configured for**

After configuring a runner in a Claude Code self-hosted environment (public beta, Team and Enterprise plans) for Amazon Bedrock or Google Cloud's Agent Platform, verify from within a session; a host shell is a separate process and can't answer the question. Three results are possible. Empty output means neither variable got through. One variable set to `1` means it did. Both `CLAUDE_CODE_USE_BEDROCK` and `CLAUDE_CODE_USE_VERTEX` showing up means Amazon Bedrock is used. Confirming actual requests takes your cloud account's metrics or request logs. Have Claude run:

```bash
env | grep -E 'CLAUDE_CODE_USE_(BEDROCK|VERTEX)'
```